**Our throttler reads `anthropic-ratelimit-tokens-remaining` from each response. I assumed it would carry over to Claude in Microsoft Foundry, but the value is missing. Bug?**

No, that is expected: Foundry does not include Anthropic's standard rate limit headers in its responses. These nine are absent:

```text
anthropic-ratelimit-tokens-limit
anthropic-ratelimit-tokens-remaining
anthropic-ratelimit-tokens-reset
anthropic-ratelimit-input-tokens-limit
anthropic-ratelimit-input-tokens-remaining
anthropic-ratelimit-input-tokens-reset
anthropic-ratelimit-output-tokens-limit
anthropic-ratelimit-output-tokens-remaining
anthropic-ratelimit-output-tokens-reset
```

Manage rate limiting for Claude in Microsoft Foundry through Azure's monitoring tools instead. Azure Monitor, for example, tracks API usage, latency and error rates. For `429 Too Many Requests` responses, use exponential backoff and retry logic in your application.